Picture two services in one organization: the first calls Claude Opus 5.5 with `speed: "fast"`, and the second calls Claude Opus 5.6 with the same setting. Capacity used by the first service reduces what remains for the second. The cause is the shared fast mode rate limit for Claude Opus 5.6 and Claude Opus 5.5, a single limit that applies on platforms where both models have fast mode. Capacity planning for these services should add their fast mode traffic together.